`expiresInSeconds`, passed to `$client->files->upload()` in the Anthropic PHP SDK (0.43.0 or later, no beta header), fixes a file's expiry at the moment of upload. Once the Claude Files API has the file, that expiry cannot be changed. A file uploaded with `expiresInSeconds: 86400` keeps its one-day lifetime, counted from the upload, and cannot later be given a longer or shorter one.